Anthropic's [Linked Identity Terms](https://www.anthropic.com/legal/linked-identity-terms), Section 2, place three duties on developers who use Sign in with Claude (beta). Maintain a privacy policy that covers Sign-In Data, such as name and email address. Present that policy and your own terms to the user before creating an account for them. Delete Sign-In Data within 30 days after the user's account with you closes or at their request, unless law requires you to keep it.